**Detecting a linked git worktree from a status line script**

Suppose you ran `git worktree add` yourself and are now working in that linked worktree with Claude Code. The `worktree.*` fields in the status line's JSON input won't help unless the session is a Claude Code worktree session, because they exist only then. The name of any linked worktree, however, is delivered to the script on stdin as `workspace.git_worktree`. In the main working tree that key is missing, so the script has to handle its absence.

```json
{
  "workspace": { "git_worktree": "feature-xyz" }
}
```